**Telling failures apart**

Ravi's nightly cleanup job at a fintech startup removes former employees from the company's Anthropic organization. When a call fails, the job logs only the HTTP status, so two different 403 failures look identical in the morning.

The Claude API's Remove User endpoint (`DELETE /v1/organizations/users/{user_id}`, a beta organization endpoint) gives a finer signal. Its specific error codes appear as the value of `error.details.error_code` in the response body: `cannot_remove_last_member` (400), `api_key_requester_unconfirmed` (403), `sandbox_egress_restricted` (403) and `concurrent_membership_change` (409). Like any method, it can also return the API's general HTTP errors, so the job should cope with failures outside that list. In Python, with the parsed body in `body`:

```python
details = body.get("error", {}).get("details") or {}
code = details.get("error_code")
```